An employee types "show me last week's log files", and the files sit in a filesystem that Claude cannot reach by generating text. The same gap appears with a company database or an internal API. It illustrates the deciding question for a Claude API design, namely whether the task demands more than the model can do from text alone. Where it does, as with these existing systems, tool use links the natural-language request to the system that fulfills it.